Eleven numbered parts, preceded by a Statement of Compliance, make up the prescribed outline for a generated trial protocol. In order they are Protocol Summary; Introduction; Objectives and Endpoints; Study Design; Study Population; Study Intervention; Study Intervention Discontinuation and Participant Discontinuation/Withdrawal; Study Assessments and Procedures; Statistical Considerations; Supporting Documentation and Operational Considerations; and References. Claude is instructed to reproduce this table of contents exactly. The instruction appears in `02-protocol-foundation.md`, which defines Step 2, the protocol foundation step, of the clinical-trial-protocol skill in Anthropic's anthropics/healthcare repository on GitHub.